Months ago, an engineer on an airline's baggage-claims assistant added organization-management rights to the single login she uses with the `ant` CLI. Every prompt test she runs from the terminal now travels with those rights attached.

That happens because an `ant` profile (a named, saved login) stores a set of OAuth scopes, or permissions, and the set rides on every token the profile mints. Privileged work therefore belongs on a dedicated profile such as `admin`, and day-to-day inference on an unprivileged one such as `default`.

She picks the profile per command with `--profile` or `ANTHROPIC_PROFILE`:

```sh
ant --profile default models list
ANTHROPIC_PROFILE=default ant models list
```

Naming `admin` in the same way selects the privileged profile. An exported `ANTHROPIC_API_KEY` or `ANTHROPIC_AUTH_TOKEN` overrides every profile (from `ant` 2.17.0, all but one passed with `--profile`), so she unsets those variables.